Two million output tokens cost $40 USD on Claude Opus 5.5 at standard speed, where output is $20 USD per million, and $80 USD on a model that charges $40 USD per million. That model is Claude Fable 5.2. Its input rate is doubled too, at $8 USD per million against $4 USD. In fast mode on the Claude API, it charges $16 USD for input and $80 USD for output per million tokens, against $8 USD and $40 USD on Claude Opus 5.5. Prompt cache reads stay at $0.20 USD per million tokens on both of these models.